**Decision Guide: Three Intuition Pumps and When They Apply**

In Anthropic's Bio-Research plugin, the scientific-problem-selection skill offers "intuition pumps", systematic prompts for research ideas. Phase 1 has Claude ask discovery questions, including two 1-5 ratings of your current idea: likelihood of success (1 is very risky, 5 is highly feasible) and potential impact (1 is incremental, 5 is transformative). Phase 2 has Claude guide you through the pumps relevant to your responses. Three of them start from different observations.

**If a technology frustrates you,** consider Pump #2, "Identify Technology Limitations", which treats fundamental limitations as opportunities. Microscopy's diffraction limit points to super-resolution microscopy. The inability of DNA synthesis to make complete genomes points to assembly methods. Genetic screens have precise input but imprecise output, which points to high-dimensional readouts. Single-gene knockouts in complex networks point to combinatorial perturbation methods.

**If a missing capability seems inevitable,** consider Pump #3, the "I Can't Imagine" Test. Complete this sentence: "I can't imagine a future in which we don't have ____, but it doesn't exist yet." Examples are proteome-scale sequencing with RNA-seq throughput, 3D tomographic imaging of live cells at molecular resolution, delivery of genome editing payloads to any cell type in vivo, and designing highly efficient enzymes as other proteins are designed.

**If your field sees a moving process as snapshots,** consider Pump #4, "Static vs. Dynamic Understanding". It holds that we understand biological "parts lists" but rarely dynamic processes. Most observations are single-timepoint and single-perturbation, yet biological systems are dynamic, like humans flowing through Grand Central Station or money through financial systems. Sample projects include real-time tracking of metabolite flux through pathways, time-resolved cell atlases with lineage tracing through entire development, and understanding growth factor signaling like turning a key in a car engine.